**Q: Two colleagues at different client sites both hit a 401 in the Claude Office add-in, but their screenshots say different things. Are these separate problems?**

Both are the same kind of failure, an invalid or expired token. The chat pane in Claude for M365 words it according to the third-party connection in use:

* LLM gateway: "Your organization's gateway didn't allow this request (HTTP 401)."
* Microsoft Foundry: "Your organization's Foundry setup didn't allow this request (HTTP 401)."
* Vertex AI configured with `gcp_base_url`: "Your organization's Vertex gateway didn't allow this request (HTTP 401)."
* Other connections: "Authentication failed. Please sign out and sign back in."

Run the token and configuration checks first even when told to sign out, because logging out deletes saved Outlook conversations.